A freelance developer inherited a codebase that mixes Kotlin with older Java classes. The imports were messy, several functions had misleading names, and she kept losing track of where things were defined. She wanted to know what language help Claude Code could offer.

The Kotlin LSP plugin for Claude Code lists key features that line up with these problems. Navigation to Kotlin and Java sources addresses the hunt for definitions across both languages. Import organization deals with the untidy imports, and rename refactoring with the poor names.

The listing names five more features: semantic highlighting, code completion, on-the-fly diagnostics, documentation hovers, and code actions with quickfixes and inspections. To use them, she installs the Kotlin LSP CLI with `brew install JetBrains/utils/kotlin-lsp` on a machine with Java 17+, and the plugin then activates on Kotlin files.